A status message that reads like "A → B → fails", dwells on implementation internals, or alludes to reasoning the user was never shown is difficult to act on. Claude Fable 5 can produce text of this kind, along with overly technical wording, in agentic or extended conversations where tool calls are numerous and the working context is large. The mitigation lives in the prompt: developers append guidance on how to write for the user, called a communication-style addendum.